**`mcpdo daemon status` and `mcpdo daemon stop`**

`mcpdo daemon status` reports whether a daemon is running, and shows its connections and idle countdown. `mcpdo daemon stop` closes every connection and stops the daemon. The daemon, `mcpdod`, is the local background process that holds MCP server connections for `mcpdo`, the experimental client in `@modelcontextprotocol/inspector`. Left alone, it exits about a minute after its last connection closes.

```bash
mcpdo daemon status
mcpdo daemon stop
```